Async tools in Claude Managed Agents sessions are a beta feature that uses the beta header `managed-agents-2026-04-01`. While the agent's scripts and tool calls are open, the client can keep working with the session in four ways: it can send the agent a message, get a report from the agent, end work early, or reconnect to the session. A typical case is a deploy that has been running for 10 minutes when the user asks how far it got and then cancels it.